**I figured the model's earlier reasoning would survive compaction on the Claude API since I still send those thinking blocks. Wrong?**

They don't survive. With threshold compaction (beta header `compact-2026-01-12`), thinking blocks located before a `compaction` block are not carried forward, and the summary is the model's only record of that earlier work. If you write custom `instructions`, which fully replace the default summarization prompt, spell out what must be retained:

```json
{
  "type": "compact_20260112",
  "instructions": "Focus on preserving code snippets, variable names, and technical decisions."
}
```

Some models, including Claude Opus 5.6 and Claude Sonnet 5.6, summarize from only the visible conversation when given custom `instructions`. On those, details found only in thinking blocks miss the summary, so keep the default prompt if you need them.